**Why to keep exported Access Transparency events**

Events you export from the Activity Feed serve two purposes later. They are the baseline for comparison when you export the same range again, which matters because checking a file against the log does not revisit the feed. They can also be proven, whenever you choose, to remain committed in the Access Transparency transparency log (beta) under the checkpoint current at that time. The command that performs this proof is `events FILE` in Anthropic's open-source verifier, `axt-verify`.